Two teams at a bike-share operator share one kubeadm cluster. The `repairs` namespace already triages mechanics' notes with Claude, and now the `marketing` namespace wants to draft newsletters. The quick proposal is to loosen the existing access pattern until both fit.

With Workload Identity Federation (WIF), a federation rule maps matching Kubernetes service account tokens to an Anthropic service account. When several namespaces need the Claude API, create a distinct rule and a distinct Anthropic service account for each one rather than widening a rule. Widening to `system:serviceaccount:*` would match every service account in the cluster.

The second rule targets the new account's `svac_...` ID:

```json
{
  "name": "onprem-marketing",
  "issuer_id": "fdis_...",
  "match": {
    "subject_prefix": "system:serviceaccount:marketing:newsletter-writer",
    "audience": "https://api.anthropic.com"
  },
  "target": {
    "type": "service_account",
    "service_account_id": "svac_..."
  },
  "workspace_id": "wrkspc_...",
  "oauth_scope": "workspace:developer",
  "token_lifetime_seconds": 3600
}
```

Its `fdrl_...` ID goes in the marketing pod's `ANTHROPIC_FEDERATION_RULE_ID`.